An ephemeral tool, as defined in Model Context Protocol (MCP) proposal SEP-2322 (Multi Round-Trip Requests, created 2026-02-03), is an MCP tool that accumulates no state on the server side. If the server needs more information to process the tool call, it can start from scratch once that additional information arrives. The proposal gives a weather app and accessing email as examples. Ephemeral is one of two tool types it describes, the other being persistent.